The OneSignal MCP server is a Model Context Protocol server listed in the Claude marketplace. According to that listing, it gives AI agents direct access to OneSignal's customer engagement platform. Once connected, agents can explore five kinds of material on the platform: users, segments, messages, templates and analytics. Tools named on the listing, such as `list_segments`, `get_template` and `list_messages`, correspond by name to several of these areas.